**New job, corporate network, everything goes through a proxy. How do I point Claude Code at it? IT offers both an HTTP-style proxy and a SOCKS one.**

Choose the HTTP-style one, because SOCKS proxies are not supported by Claude Code. Claude Code respects the standard proxy environment variables. `HTTPS_PROXY` is the recommended choice, and `HTTP_PROXY` is the fallback for cases where HTTPS isn't available:

```bash
# HTTPS proxy (recommended)
export HTTPS_PROXY=https://proxy.example.com:8080

# HTTP proxy (if HTTPS not available)
export HTTP_PROXY=http://proxy.example.com:8080
```

Swap in the host and port that your IT team gave you. Run the export before starting Claude Code, as shell variables are read once when it launches.